Moving a live app's homepage from `example.com` to `www.example.com` is enough to shut ordinary users out of Sign in with Claude (beta). From then on only test users get in, and that lasts until Anthropic approves; reverting to `example.com` leaves the restriction standing. Switching subdomains, deleting the homepage's hostname, or adding one triggers the same result. The setting behind all of these cases is the homepage hostname of the OAuth app in the Claude Console.